**Sending `diagnostics` on every turn**

The `diagnostics` object, which opts a Messages request in to cache diagnostics on the Claude API, should be sent on every turn of a conversation. On the first turn, `previous_message_id` is set to null:

```json
"previous_message_id": null
```

Anthropic gives the reason for this pattern: a fingerprint is stored only for requests that include the object. Cache diagnostics is the feature that compares consecutive requests to find where the prompt prefix diverged and so explain a prompt cache miss.